**Helena and the Enterprise Agents Compared**

The Helena by Enrich Labs connector for Claude names five agents. Helena is the default. The other four are available for routing on Enterprise plans, and the plugin's marketplace listing gives each of them a stated specialty.

| Agent | Availability | Stated area |
|---|---|---|
| Helena | Default agent | Paid ads, SEO, email, social and analytics |
| Angela | Enterprise plans | Email |
| Kai | Enterprise plans | Social listening |
| Sam | Enterprise plans | SEO and content |
| Paul | Enterprise plans | Paid advertising |

Some of these specialties overlap with work that Helena does itself. Paul is the agent for paid advertising, yet Helena also covers that field: it analyzes ad performance and, on request, will launch, manage and optimize campaigns on Google Ads, Meta and TikTok Ads.

A similar overlap appears with Sam. SEO, or search engine optimization, is part of Helena's own remit, which includes researching keywords and drafting or publishing blog posts and landing pages.

The social area is described in different words for the two agents involved. Kai's area is given as social listening, while Helena's social work is about outgoing posts. Helena drafts them, schedules them and publishes them for five networks: Instagram, TikTok, LinkedIn, X and Facebook.

TikTok therefore appears twice among Helena's capabilities, once as TikTok Ads for paid campaigns and once as a network for social posts.